Step five of the six-step procedure for taking Claude API calls out of a `limited` cloud sandbox in Claude Managed Agents (beta, header `managed-agents-2026-04-01`) is titled "Remove other organizations' keys," and the title marks its scope. It deletes each API key owned by another organization from the files, repositories, agent prompts, deployments and vault credentials searched in step one. Keys owned by the session's organization, meaning the one that runs the session, stay where they are. So do keys from organizations on the trusted list. A Claude Code routine token is the exception: even when a trusted organization owns it, it counts as another organization's key.